The library systems developer at a public university can't find a company number anywhere, and the institution has no owner to name. A vendor whose Claude-based cataloging tool the librarians use has asked the university to apply to Anthropic.

Universities give different details when they apply from a vendor's link for zero data retention or Enterprise Frontier Safeguards (EFS, in beta). A public university collects an accreditation ID and a government web page that names it. It can skip the finance figure, the majority owner and the registration number.

A private university gets a smaller reduction: it collects an accreditation ID and can skip only the registration number.

One exception applies if the applicant isn't the university proper. A separate legal entity, or a government-owned or controlled lab, enterprise or fund, still gives its registration details.